**Labeling report rows as customer-paid**

A finance report that needs a "paid by" column has to derive it, because the Usage and Cost Analytics API provides neither a payer field nor a payer filter. For apps on Linked billing (Claude Platform OAuth, in beta), the evidence is in the cost data: look for rows that have a positive list price and no cost to you. Such a row was usually paid in full by the customer. The values to compare come from the cost endpoint, namely `list_amount` above 0 and `amount` at 0.